Agents calling a school directory's MCP server keep sending one-letter searches and getting back failures that explain nothing. Mei, the developer, wants inputs checked as they arrive and errors that teach the caller what to fix.

Her concerns appear in the implementation quality checklist of the mcp-builder skill's Node/TypeScript guide, in Anthropic's anthropics/skills repository, for projects already on v1 of the TypeScript SDK. All tools should use Zod schemas for runtime input validation with `.strict()` enforcement, proper constraints and descriptive error messages. A shortened version of the guide's search schema:

```typescript
const UserSearchInputSchema = z.object({
  query: z.string()
    .min(2, "Query must be at least 2 characters")
    .max(200, "Query must not exceed 200 characters")
    .describe("Search string to match against names/emails")
}).strict();
```

The checklist also asks for comprehensive tool descriptions with explicit input/output types, return value examples and complete schema documentation, and for error messages that are "clear, actionable, and educational."